**Introspection credentials for an MCP server**

Introspection credentials are the credentials that a Model Context Protocol (MCP) server holds at the authorization server so it can call the token introspection endpoint (RFC 7662), where it checks access tokens that clients send. They belong to the MCP server itself and must carry permission to introspect tokens issued for that server. If the permission is missing, the authorization server may not return an error at all. It might instead describe valid tokens as inactive.